**Giving a Go MCP server its name and version**

To call a Go server for the Model Context Protocol (MCP) "weather" and mark it as version "1.0.0", you state both values at the moment the server is constructed. They go into an `mcp.Implementation` struct from the MCP Go SDK. A pointer to that struct, followed by `nil`, is handed to the constructor `mcp.NewServer`, which returns the server that tools are later registered on.

```go
server := mcp.NewServer(&mcp.Implementation{Name: "weather", Version: "1.0.0"}, nil)
```